The owner of a pottery studio approves a class-description app's link to her Claude organization on the front-desk computer, then signs out straight away. Moments later the app's back end can't finish the connection.

Signing out is one documented cause of `invalid_grant` at the code exchange in Claude Platform OAuth (a Beta Service), the step that trades the authorization code for tokens at `https://auth.claude.com/v1/oauth/token`. The causes to check are these:

- The person who approved has signed out.
- The code expired or was already used. It lasts 5 minutes and works once.
- The customer approved again with the same scopes while their connection has a refresh token.
- The code doesn't match the `redirect_uri` or the PKCE `code_verifier`.

A mismatch uses up the code, so correcting the value and resending that same code won't succeed.